While extending a podcast show-notes generator, a Ruby developer pastes one extra line into the existing `client.messages.create` call to switch on a capability that Anthropic still labels as beta. The line is a `betas:` array, and the developer wonders whether anything else must change.

The method has to change as well. In the Anthropic Ruby SDK, the `betas:` argument is valid only on `client.beta` methods and is not valid on the non-beta path. The request therefore moves from `client.messages.create` to `client.beta.messages.create`. Here the beta feature is task budgets, whose identifier is `task-budgets-2026-03-13`, used with Claude Opus 5.6:

```ruby
response = client.beta.messages.create(
  model: :"claude-opus-5-6",
  max_tokens: 16000,
  output_config: { task_budget: { type: :tokens, total: 64_000 } },
  tools: [...],
  messages: [...],
  betas: ["task-budgets-2026-03-13"]
)
```